Block-level `cache_control`, known as manual cache control, is the alternative to automatic caching in the Claude API. The property is added to specific content blocks instead of the top level of the request. Automatic caching remains the recommended option; the manual form is the one to choose when fine-grained control over what gets cached is needed. A marked text block in the TypeScript SDK looks like this:

```typescript
{
  type: "text",
  text: "You are an expert on this large document...",
  cache_control: { type: "ephemeral" },
}
```